**Build log: an internal Rust tool grows over four weeks**

The tool began with a plain `cargo add anthropic`, which installs the Anthropic Rust SDK (beta) for the Claude API. Each later requirement mapped to one Cargo feature, an optional part of the crate that a project turns on by name.

**Week 1: structured outputs.** The team already had Rust types for the data it wanted from Claude and preferred not to write matching JSON schemas by hand. The `schemars` feature derives those schemas from your types.

```bash
cargo add anthropic --features schemars
```

**Week 2: tests.** The developers wanted replies that they controlled. `test-util` adds a mock client, `MockHttpClient`. A test queues a response with `push_message()`, runs the code, and reads the recorded request with `last_request()`.

```bash
cargo add anthropic --features test-util
```

**Week 3: the Admin API.** A new command in the tool had to call the Admin API, which the crate provides under the `admin` feature.

```bash
cargo add anthropic --features admin
```

**Week 4: traces.** The operators asked to see Claude calls in OpenTelemetry. The feature for that is named `opentelemetry-0_33`. Once it is on, the SDK emits a span for each request to the tracer provider that the application registers, so the team also added that registration to the tool.

```bash
cargo add anthropic --features opentelemetry-0_33
```